A tester may want to see which TestDino exploratory sessions are assigned to a given person, which belong to a release, or which carry certain tags. Sessions can also be narrowed by their state, their status or their session type. The tool that handles all six kinds of discovery is `list_sessions`, one of the four session tools described in the testdino-sessions skill of the TestDino plugin for AI coding agents.